**How to give a lead agent a reviewer and a test writer (Python SDK, Claude Managed Agents)**

This how-to uses Claude Managed Agents, a beta feature (header `managed-agents-2026-04-01`), and the `multiagent_20261001` type, which is unavailable on Amazon Bedrock. A subagent is an agent to which the session's agent delegates a task.

1. Create the two specialists first and keep the results as `reviewer_agent` and `test_writer_agent`.
2. Create the lead agent and name both specialists in `subagents.predefined_agents`:

```python
lead_agent = client.beta.agents.create(
    name="Engineering Lead",
    model="claude-opus-5-6",
    system="You coordinate engineering work. Delegate code review to the reviewer agent and test writing to the test agent.",
    tools=[
        {"type": "agent_toolset_20260401"},
    ],
    multiagent={
        "type": "multiagent_20261001",
        "subagents": {
            "type": "enabled",
            "predefined_agents": [
                {"type": "agent", "id": reviewer_agent.id},
                {"type": "agent", "id": test_writer_agent.id},
            ],
        },
    },
)
```

3. Note which versions you get. Neither entry has a `version`, so each is pinned to the specialist's latest version when the lead agent is created, or when an update sends the list. Add `"version": reviewer_agent.version` to an entry to choose a version explicitly. A plain ID string such as `reviewer_agent.id` is shorthand for the unversioned object.
4. Account for the defaults. The lead can still delegate to inline agents, which are unsaved agents that it defines on the spot. It can also use dynamic workflows, programs that run many agents in the background. Both stay on until you turn them off.
5. If workflows should use the reviewer too, add it to `workflows.predefined_agents`. That list is separate and is still empty here.
6. For a model that the session's primary thread (the session-level event stream) can consult mid-turn, add `"advisor": {"type": "enabled", "model": "<model id>"}` directly to the `multiagent` block. It does not go in `predefined_agents`.